**Q: I followed a tutorial and built a little dice-rolling Agent Skill in VS Code with GitHub Copilot. My teammate uses Claude Code, though, and another one is on OpenAI Codex. I assume skills are tied to one tool, so do I have to write three versions?**

No, one version is enough. Agent Skills are an open format, which means the same skill works in any compatible agent. VS Code with GitHub Copilot, Claude Code and OpenAI Codex are all compatible, so the folder and `SKILL.md` file you wrote for dice rolling serve all three of you.

The condition is that the agent supports the Agent Skills format. Also keep in mind that `.agents/skills/`, where you probably put the skill, is the directory that VS Code searches by default.